A parking app's team is writing an incident timeline. Its feature that rewrites garage notices into short push messages ran on Claude Haiku 3.5, and a manager asks when the first public warning about that model appeared.

Anthropic announced the deprecation of Claude Haiku 3.5 on December 19, 2025. That announcement was the signal to plan a move to another model.

The retirement itself came on February 19, 2026. From that date, requests to Claude Haiku 3.5 (`claude-3-5-haiku-20241022`) on the Claude API returned an error, while the model remained available on Amazon Bedrock and Google Cloud. The recommended upgrade was Claude Haiku 4.5. The timeline therefore needs two entries: deprecation announced on December 19, 2025, and retirement on the Claude API two months later.